`IZoomSDKAudioRawDataDelegate` and `IZoomSDKVideoRawDataDelegate` are the two delegates through which a Zoom Meeting SDK bot receives media, according to the Zoom plugin's Meeting SDK Bot (Linux) guide. The audio delegate delivers PCM data, and the video delegate delivers YUV420 frames. The guide places both in stage four of its bot flow, processing media streams:

```text
Audio: PCM data via IZoomSDKAudioRawDataDelegate
Video: YUV420 frames via IZoomSDKVideoRawDataDelegate
```